**My skill works perfectly in the terminal, but the scheduled task I set up in the cloud says the skill wasn't found. Is my `SKILL.md` broken?**

Check where the skill is saved first. If it exists only in `~/.claude/skills/` on your machine, Claude Code reports it as not found when a cloud scheduled task invokes it. Each run of a cloud scheduled task starts as a fresh cloud session, and cloud sessions don't read that folder.

You can fix this by enabling the skill for your claude.ai account, although some sessions in a self-hosted environment don't load account skills. You can also commit it to the repository's `.claude/skills/`. Desktop scheduled tasks behave differently: they run locally and do load `~/.claude/skills/`.